**Letting a proxy identify Claude apps gateway traffic**

A proxy that you run between the Claude apps gateway and a model provider may choose routes, or attribute usage, by reading a request header. The gateway can attach constant headers for this purpose, separately for each upstream (each inference destination listed in `gateway.yaml`). The provider sees them as well if your proxy doesn't remove them. All replicas of the gateway must run Claude Code v2.1.277 or later before you use the option, which is the `headers:` setting on the upstream.